**`new Client()` lookup order in the PHP SDK**

`new Client()` with no `apiKey`, `authToken`, or `credentials` finds its credential by itself. In the Anthropic PHP SDK release for Claude API version `2026-10-21`, it takes the first of these that is set:

1. `ANTHROPIC_API_KEY`
2. `ANTHROPIC_AUTH_TOKEN`
3. The profile that `ANTHROPIC_PROFILE` names
4. The workload identity federation variables
5. The active profile on disk, which is the one named in the `active_config` file, otherwise `default`

Earlier versions placed the active profile ahead of the federation variables, and they used no profile at all when the `active_config` file was absent.